**Since the Anthropic C# SDK is strongly typed, am I stuck whenever some part of the Claude API has no C# type yet?**

No. The types in the Anthropic C# SDK are there to make the documented Claude API convenient to use, for example `MessageCreateParams` for a message request and `Message` for its response. They don't mark the limit of what the SDK can work with. It also supports working with parts of the API that are undocumented, and with parts that the SDK doesn't yet support. A missing C# type for something you need therefore doesn't rule out using the SDK for it.